`thinking.types.between_tools` describes one thinking setting for each model that the Claude Models API returns. It sits in the `capabilities` object and concerns the setting that turns off up-front thinking:

```
thinking: {type: "between_tools"}
```

When a model answers that setting with a 400 error, `supported` is `false`. A value of `true` doesn't rule out rejection. The API may still refuse the request for another reason, for example an effort level that the model doesn't allow together with `"between_tools"`.